**Q: I'm on a cheaper plan and want to run Haiku 5.5 in Claude Code on a big repo. Do I need to upgrade to get the large context window?**

No upgrade is needed. When Claude Code connects to the Anthropic API, Haiku 5.5 runs with the 1M token context window on every plan.

Cost is the thing to watch. Haiku 5.5 has two per-token rates, and a request whose prompt is longer than 100K tokens is charged the higher one. A long session on a large repository can cross that line as the conversation grows. Anthropic's pricing page lists both rates, so check them before you let Haiku 5.5 sessions run long.